A course designer wants subtitles for a recorded workshop, while a data analyst on her team wants the spoken words with times attached in a structured form. They wonder whether one file serves both.

Zoom cloud recordings have two separate text file types for this, according to the file types reference in the Recording & Transcription guide of the Zoom plugin for Claude. The TRANSCRIPT type is a .json file, a JSON transcript with timestamps, which matches the analyst's request. The VTT type is a .vtt file of captions in the WebVTT format, which matches the designer's.

The guide's webhook handler saves TRANSCRIPT files under the label `'transcript'` and VTT files under `'captions'`. To pick the transcript out of an API response, it uses:

```javascript
const transcriptFile = response.data.recording_files.find(
  f => f.file_type === 'TRANSCRIPT'
);
```